Kenji maintains a plugin for game studios in a private GitHub repository. He commits to it daily, so his permissions are fine, yet the listing form says that an app can't get to his code.

The message in the developer portal for Anthropic's directory (claude.ai/directory/manage) is **The Claude GitHub App can’t reach this repository**. Push access alone doesn't let the portal read a private repository. The Claude GitHub App must also be installed on that repository and connected to Kenji's Claude organization, and the message appears when it isn't.

The message comes with an **Install the Claude GitHub App** link. Kenji follows the link, installs the app, and then selects **Validate** again. He also has to agree to the source upload, the remaining condition for validating and submitting a plugin from a private repository.